**Tax Season Organizer: required parts of the quarterly estimate**

The `tax-season-organizer` skill, part of Anthropic's small-business plugin in the knowledge-work-plugins repository, treats two features of its quarterly US estimated tax document as not negotiable. The tax year appears in the header, and the Assumptions section lists every assumption. Those assumptions are the bracket rate, the business structure, the exclusion of state taxes, the deductible half of self-employment tax, and the deductions that were not applied. The skill's stated reason is that the accountant adjusts the estimate from those levers, "so leaving one out costs them a rebuild."